**The dashboard my analytics connector shows sits right inside Claude, so Anthropic made it and stands behind what it displays, correct?**

No. The app that an interactive connector displays in a Claude conversation is provided by the connector's developer, and that developer is responsible for the content shown. Trust the app only as far as you trust the developer.

To see how closely Anthropic has reviewed the connector, check its verification label, which is Verified, Community, or Custom. Custom means the connector was added by its address instead of from the Connectors directory and that Anthropic hasn't reviewed it. Also check what a button does before selecting it, because a change made in the app can happen in the service immediately.